NextAuth.js v4 is one library known to skip checks in the Sign in with Claude flow (beta). When you supply your own token request in place of the built-in one, NextAuth.js v4 doesn't perform Step 2, the check of `state` and `iss` on the callback, or Step 4, the validation of the ID token, which includes its signature. Write those checks into your own code whenever you override the token request in this version.